Developers who want to see URL-based client registration working in MCP can study a prototype that covers both ends of the exchange. It shows a client publishing its metadata document and a server retrieving and checking it. It also shows how the mechanism plugs into MCP's existing OAuth flows and how errors and fallbacks are handled. The code is in the MCP TypeScript SDK repository, `modelcontextprotocol/typescript-sdk`, as pull request #839, and it accompanies SEP-991 (created 2025-07-07), the proposal for OAuth Client ID Metadata Documents.